A bucket and a review team are what an eligible organization supplies to get this kind of Zero Data Retention on Claude's most capable models. Encrypted prompts, responses, and model reasoning, together called Sealed Safety Data, are written to the bucket. The organization's people go through the cases that automated safety monitoring flags, known as Safety Cases, since Anthropic Human Review is never on in this setup. Customer-owned storage and customer review arrive together as the two parts of Enterprise Frontier Safeguards (EFS), which is in beta.